An agent in Claude Managed Agents (beta) sometimes has to read or process material that the developer already holds, for example data to work from while producing a deliverable. Getting that material to the agent takes two steps: upload the files, then mount them in the sandbox, the environment inside which the session's agent works with files. Managed Agents calls this capability adding files.